Marcus edits a newsletter for freelance designers and is writing a short item on why AI companies revise their user agreements. He wants Anthropic's own stated reason in place of his speculation, and he is looking at the change from April 2024.

The Anthropic Privacy Center article "Terms of Service Updates" supplies that reason. In covering the Consumer Terms of Service changes effective April 15, 2024, Anthropic stated that it reviews its policies and terms to ensure it is providing the highest level of protection and clarity for its users.

Marcus can attribute that statement to Anthropic and note the date. One of the changes from that update fits the clarity goal directly: Anthropic reorganized and simplified the terms, with some help from Claude, to make them easier to understand. Anthropic also encouraged users to read the updated Terms of Service in full.